During code review of a threat-report summarizer, two engineers disagree. One says the string naming the model always points at one fixed release, and the other believes it can be a shorthand. Neither can cite anything, so the pull request stalls.

The Claude Platform page "Model IDs and versioning" is the place to settle it. It explains how three things work: model IDs, aliases and pinned snapshots. The address is https://platform.claude.com/docs/en/about-claude/models/model-ids-and-versions.

A model ID is the identifier that a platform uses for a model, and it can differ by platform. For Claude Mythos 5.1, which only organizations verified through Anthropic's verification programs can use, the IDs are:

- `claude-mythos-5-1` on the Claude API, Microsoft Foundry and Claude Models on Google Cloud (Google managed or Anthropic managed)
- `anthropic.claude-mythos-5-1` on Amazon Bedrock
- `global.anthropic.claude-mythos-5-1` on Amazon Bedrock (bedrock-runtime)